**Q: I like typed Python. Can a Claude Agent SDK custom tool have a typed input schema where some keys are optional, or do I have to hand-write JSON Schema?**

Use a TypedDict class. In the Claude Agent SDK for Python, that is the route to a typed schema with optional keys for a custom tool defined with the `@tool` decorator.

The two other forms compare like this. The simple dict that maps names to types, such as `{"latitude": float}`, requires every key, so it can't express an optional argument. The full JSON Schema dict can: you leave the parameter out of `required` and read it with `args.get()`. Whichever form declares a parameter optional, its default value is applied in your handler.